**`type` in the Delete Invite response**

The `type` field in the response of the Claude API's Delete Invite endpoint states the deleted object type. For Invites its value never varies: it is always the string `"invite_deleted"`. Delete Invite is the beta organization endpoint, called as `DELETE /v1/organizations/invites/{invite_id}`, that deletes a pending invite. The field appears in the JSON body like this:

```json
"type": "invite_deleted"
```